If a visitor reports that they see no comments on a page you published from Claude Code, check how they reached it. Comments on an artifact, Claude Code's live web page on claude.ai, are hidden from anyone who has nothing beyond the public link, and such a visitor can't post one either. You lose no discussion by making the page public, since earlier threads remain in place for you and the artifact's editors to read and answer. This is how comments behave under public sharing.